**Pull request description: give the Claude client its own completion executor**

**Component:** summary writer, Anthropic Java SDK, async calls.

**Why.** We chain `thenApply` onto each `CompletableFuture<Message>` and insert the summary into the database there. Callbacks chained before a call completes run on the client's completion executor, the same executor that starts async requests and processes their responses. By default it has up to 64 threads. When inserts are slow, all 64 can be waiting on the database, and the SDK then runs work on the submitting thread. That can block our calling thread or one of the HTTP client's threads.

**What changes.** The client is built with a dedicated executor through `completionExecutor`, a builder method available in the latest version of the Java SDK. Our runtime predates Java 21, so it is a cached pool.

```java
AnthropicClientAsync client = AnthropicOkHttpClientAsync.builder()
    .fromEnv()
    .completionExecutor(Executors.newCachedThreadPool())
    .build();
```

**Alternatives rejected.**

- *More clients to get more threads.* An application should have one client. Every client owns a connection pool and thread pools, and sharing them across requests is more efficient.
- *Reusing the application's worker pool.* It is an `ExecutorService`, and closing the client shuts down such an executor. The supplied executor should not be shared with other code or other clients.

**Notes for reviewers.**

- Shutdown now waits for in-flight calls before closing the client. Closing earlier can make a call fail with `RejectedExecutionException`.
- A callback attached after its future has completed runs on the attaching thread, so the new executor does not cover that case.